A second-grade teacher returning from leave wants her entire morning of reading instruction planned, not just one phonics segment.

The `k12-lesson-plan-creation` skill in Claude for Teachers describes a full K–2 literacy block of 60–80 minutes, used when the teacher asks for the whole block. Its typical arc is:

1. Phonological Awareness (oral only, no print)
2. Phonics (explicit phoneme-grapheme mapping; decode and spell together; real and nonsense words)
3. Decodable Practice (connected text using only patterns already taught plus known high-frequency words)
4. Read-Aloud (complex, content-rich text, nonfiction at least half the time; oral text-dependent questions)
5. Vocabulary & Discussion (2 Tier 2 words)
6. Shared Writing (co-construct 1–2 sentences)
7. Exit Ticket (one word-reading item and one word-spelling item on the target pattern)

Had she asked to introduce a single pattern, the skill would call for a 30–40 minute lesson instead.